**Proving that a user plugin changed a permission verdict**

Comparing two runs of the same dispatch, one with the person's plugins and one that leaves their tier out via `next.to(e, "append")`, shows whether those plugins altered a Claude Code `tool.check` answer. A difference that is not a tightening can only come from the user tier. In that case the clean run's deny or ask replaces the chain's answer in full, engine's reason included, except for the plain prompt (an ask naming nothing that no host answers). A plugin's deny over an ask survives. One gap remains: the resulting tool-result row can be reworded at `session.append`. The sec-default mod performs this comparison.